`"type": "agent_toolset_20260401"` marks the entry that controls the built-in tools of an agent in Claude Managed Agents (beta header `managed-agents-2026-04-01`). The entry sits in the `tools` array of the JSON body sent to `POST https://api.anthropic.com/v1/agents`, and its settings determine which of those tools the agent may use. In the fragment below, the entry withholds both web tools, which should be on only when the job as described needs the web.

```json
"tools": [
  {
    "type": "agent_toolset_20260401",
    "configs": [
      { "name": "web_fetch", "enabled": false },
      { "name": "web_search", "enabled": false }
    ]
  }
]
```